A freelance event planner named Devon knows his client's Slack channel only by the name in his sidebar, `#gala-logistics`. He wondered how an assistant could find the right conversation when that name is all he can offer.

The `summarize-channel` command, part of the partner-built Slack plugin in Anthropic's anthropics/knowledge-work-plugins repository on GitHub, handles this in its first step. It tells Claude to call the `slack_search_channels` tool to find the channel ID that matches the name provided. Before the search runs, Claude is told to strip any leading `#` from the argument, so Devon's input is searched as `gala-logistics`. Only after this lookup does the command move on to reading the channel's messages. Devon doesn't have to find the ID himself, since looking it up from the name is the job of that opening step.